**My agent loop runs any fully formed `tool_use` block it finds in a Claude API response. That's safe as long as the block is complete, right?**

Not when the response was refused. A safety refusal can arrive after Claude has already finished writing a `tool_use` block, its request to call one of your tools. In that case the block looks whole, but the response's `stop_reason` reads `"refusal"` where you would otherwise have seen `"tool_use"`.

Tool calls from a refused response shouldn't be executed. Have your loop read `stop_reason` first. On `"refusal"`, skip the tool call and discard the content produced so far, since a block being complete isn't enough reason to run it.